**Financial models hinge on judgment calls like the discount rate. How can a Claude Managed Agents rubric grade those without hardcoding the right number?**

Require that assumptions and methods be stated or justified. In an outcome (beta), a grader scores the agent's artifact against each rubric criterion, and a criterion can check disclosure instead of a fixed value. An example rubric for a discounted cash flow (DCF) model does this:

```markdown
## Discount Rate
- WACC is calculated with stated assumptions for cost of equity and cost of debt
- Beta, risk-free rate, and equity risk premium are sourced or justified

## Terminal Value
- Uses either perpetuity growth or exit multiple method (stated which)
```

The last line allows two methods, provided the model says which one it used. WACC is the weighted average cost of capital.